**WebFetch in Claude Code gave me `Invalid URL` for `http://localhost:3000`, which is a perfectly valid URL. A colleague sees different text. What's going on?**

The wording depends on the version. Before Claude Code v2.1.268, WebFetch reported URLs whose hostname has no dot, such as localhost or a bare intranet name like `http://wiki/`, with a generic `Invalid URL` error. From v2.1.268, the message states the actual reason: `WebFetch cannot fetch localhost or other hostnames without a dot. To reach a local server, use Bash with curl instead.`

The dotless hostname is what WebFetch objects to, so updating gives you clearer text but not access. To reach that server, Claude uses `curl` through the Bash tool.